**Five assumptions that don't hold in Claude Managed Agents**

Claude Managed Agents (beta) runs the agent loop on Anthropic's infrastructure. Habits from the Messages API or the Claude Agent SDK lead to some wrong guesses about it.

**"A new model means retuning `max_tokens` and `thinking`."** Managed Agents manages both, along with the conversation history, so you change none of them. Your preparation goes into text: use the new model's prompting guide to draft revisions of the system prompt, the agent's skills and the messages you send.

**"Switching models means building a new agent."** You update `model` (C#, Go: `Model`) on the existing agent definition. The next session you create uses the new model, except in certain cases that keep the old one.

**"My inference location survives the switch."** The `inference_geo` setting (Java, PHP: `inferenceGeo`; C#, Go: `InferenceGeo`) lives inside `model` and pins where inference runs. Leave it out of an update to a new model and the pin is gone. An agent that lists other agents with the same pin gets a 400 error instead, and the fix is to send the pin.

**"If the update went through, the model works."** A workspace without the model's required data retention can get a successful update and then see `session.error` events when sessions call the model. Access, rate limits and retention are checks to make in advance.

**"`auto` gives me what my `PreToolUse` hook did."** Under the `auto` permission policy the server evaluates each call, and calls that it deems safe never reach your client. To review every built-in tool call, set `permission_policy: always_ask`. For custom tools, place `PreToolUse` and `PostToolUse` logic where your client handles `agent.custom_tool_use` events.